An on-call engineer argues at a retrospective that one-line changes are too small to deserve a careful look. A colleague answers with a case Anthropic described in March 2026, when it introduced Code Review for Claude Code. At Anthropic, a one-line change to a production service looked routine, the kind of diff that normally gets a quick approval. Code Review flagged it as critical, because the change would have broken authentication for the service. Anthropic called it a failure mode that is easy to read past in the diff but obvious once pointed out. The change was fixed before merge, and the engineer involved said afterwards that they would not have caught it on their own.